**What's the right retry pattern when the Claude TypeScript tool runner throws while streaming because the tool input isn't parseable JSON? Looping over the same runner again didn't work.**

Tool-input JSON that cannot be parsed at all rejects the `for await` loop, and a consumed runner cannot be iterated a second time. Catch the error, rethrow anything that is an `Anthropic.APIError`, and build a fresh runner from `runner.params`. Those params hold the conversation so far without the failed turn, so completed tool calls are not run again. Cap consecutive failures and reset the counter after each completed turn. Here `runner` is declared with `let` and was created by `client.beta.messages.toolRunner` with `stream: true`:

```typescript
for (let attempt = 0; ; attempt++) {
  try {
    for await (const messageStream of runner) {
      const message = await messageStream.finalMessage();
      attempt = 0; // turn completed; check message.stop_reason here
    }
    break;
  } catch (err) {
    if (err instanceof Anthropic.APIError || attempt >= 2) throw err;
    runner = client.beta.messages.toolRunner({ ...runner.params });
  }
}
```